An online furniture store lets its agent request refunds through an operation that the store's backend performs. At present the backend carries out every request it receives. The developer wants each one checked first.

Claude Managed Agents (beta) can do that check on the server. The refund operation is a custom tool: Claude emits a structured request, and the store's code executes it. Setting the tool's `permission_policy` to `{"type": "auto"}` has the server check each call to that tool:

```json
"permission_policy": {"type": "auto"}
```

The field is named `permissionPolicy` in the Java and PHP SDKs, and `PermissionPolicy` in the C# and Go SDKs.

Because the application is the one that runs custom tools, the setting needs a matching change in the backend. The store's code has to run only the calls that are allowed.